**Checking what chat-only members will get from a plugin**

Before telling colleagues who only use claude.ai chat that an organization's plugin will do something, the person rolling it out on a Team or Enterprise plan should confirm that chat loads the component responsible. Plugin feature support across platforms is the reference for that check. Components a surface doesn't load are skipped there, and that skipping is what allows one plugin folder to serve chat, Cowork and Claude Code users alike.